**"The path to an AI-native SDLC" on legacy apps and monorepos**

Anthropic's December 2026 article "The path to an AI-native SDLC" suggests having Claude draft a repo map, a description of a codebase's main areas, build and test steps, conventions and common problems. It warns, however, that such a map may not be enough for legacy apps and monorepos. For those codebases it advises keeping current documentation, both technical and non-technical, in a place Claude can access, such as a wiki. The documentation can include API documentation, business rules and logic, and how key workflows run.